Committing the eval is the recommended option among three that `/claude-api hillclimb` offers when the eval and flow directory aren't already committed at the end of a run. The alternatives are committing the eval together with its transcripts, or not committing. The choice is presented with fresh file and size counts, since several rounds now exist. An eval kept in the repository lets the team re-baseline its Claude-powered app on the next model without rebuilding the eval.